Microsoft Foundry offers parallel tool use, the feature in which Claude requests several tools within one response, with stable status. The same status holds on the other supported platforms: the Claude API, Claude Platform on AWS, Amazon Bedrock, Amazon Bedrock (bedrock-runtime), Claude Models on Google Cloud (Anthropic managed) and Claude Models on Google Cloud (Google managed).